`ClaudeOrchestratorPollStale` is a warning-severity sample Prometheus alert for the orchestrator, the optional autoscaling process that starts runners in a Claude Code self-hosted environment (public beta on Team and Enterprise plans). It fires when the orchestrator has not polled in over 90 seconds and that lasts 2 minutes. The matching runner alert uses 60 seconds, but the orchestrator's poll loop waits on hook execution, so its threshold is higher. Tune the value for your deployment.

```yaml
- alert: ClaudeOrchestratorPollStale
  expr: claude_code_self_hosted_orchestrator_last_poll_age_seconds > 90
  for: 2m
  labels: {severity: warning}
```